**Q: New to the Compliance API here. Can I see when people make new Claude Design projects, and whether they started fresh or copied something?**

You can. Query `GET /v1/compliance/activities` and look for activities of type `design_project_created`, which come back as `DesignProjectCreated` objects. Each one records the creation of a Claude Design project and names the new project in `design_project_id`.

The `creation_method` field answers your second question. It holds one of four values: "direct", "duplicate", "remix", or "template_from_project". An optional `project_type` field says what kind of thing was created: "project", "template", or "design_system". Because `project_type` may be missing or null, don't rely on it always being there.